Project and file deletes in the Claude Compliance API can return 403 Forbidden for a reason unrelated to the key's scopes. This applies to a project in the new projects experience, and the case is known as Delete refused by organization settings. The response usually carries an error code, though not always. Where a Compliance API response has an error code, it is found in `error.details.error_code`, which helps separate this case from a scope rejection.